A nightly job that processes Claude API work for three end customers needs at least three Message Batches if each customer's usage is to be attributed correctly. All requests in a batch share the user profile ID that accompanies the batch, so combining customers would file everything under one `uprof_` ID. When the job counts tokens for a customer, those token counting requests are attributed the same way as Messages requests. In all of these cases the ID travels in the `anthropic-user-profile-id` header.